**How to add refusal handling when leaving Claude Mythos 5**

Code written for Claude Mythos 5 (`claude-mythos-5`) may never look for a refusal. That model, the successor to the invitation-only `claude-mythos-preview`, ran no safety classifiers, so `stop_reason: "refusal"` does not occur on it. The assumption does not carry to later models.

**Step 1: decide whether to move.** Claude Mythos 5 and Claude Fable 5 (`claude-fable-5`) are an earlier release that is still served and selectable by id. They match Claude Fable 5.1 in tier, limits and per-token price, but cache reads cost $1 per million tokens rather than $0.25.

**Step 2: pick the target.** Prefer `claude-mythos-5-2` for new work where the organization has access, and `claude-fable-5-2` otherwise. The two are the same model in capabilities, limits, per-token pricing and API behavior. Claude Mythos 5.2 is restricted to organizations verified through Anthropic's verification programs, the Cyber Verification Program being one example. The intermediate Claude Mythos 5.1 (`claude-mythos-5-1`) is the same model as Claude Fable 5.1, is offered only to verified organizations, and is unavailable on Claude Platform on AWS.

**Step 3: branch on the stop reason.** Claude Mythos 5.1 runs safeguards that depend on the access program, so callers must handle `stop_reason: "refusal"`. Claude Fable 5.2 can also return `refusal`.

**Step 4: find code that alters earlier turns.** Claude Mythos 5.1 differs from Claude Fable 5.1 in one respect: the API enforces its history-editing check, which targets edited conversation history, by default on the Claude API, Vertex and Foundry. Claude Mythos 5.2 and Claude Fable 5.2 enforce that check for every account.